Annelise, a project manager, is overseeing a complete overhaul of a cookware brand's StoreConnect shop. She first needs a plan that puts the work in a safe order, and afterwards she needs the pages themselves built.

Two agents in the StoreConnect Agent Skills plugin for Claude match those two needs. The `sc-store-designer` agent is for a new store or major redesign. It plans StoreConnect builds and redesigns, coordinates content, data, theme and quality work, and defines a safe implementation sequence, which is the ordering Annelise is after.

Hands-on building falls to `sc-theme-developer`, the agent for storefront theme and frontend work. It implements StoreConnect Liquid templates, theme assets, forms, components, controllers and styling. In short, the designer agent plans and coordinates, and the developer agent implements the theme.